Five tests stand between a streamed Claude API response and tool execution in a hand-written Python loop. First, a paused turn is appended and re-sent (`pause_turn`). Second, a schema failure raises (`schema_enforcement_failed`). Third, the loop exits when the turn ended, was refused, or holds no `tool_use` blocks (`end_turn`, `refusal`). Fourth, truncation raises (`max_tokens`). Fifth, every other value except `tool_use` raises as an early stop. The third test also looks at the content blocks, and all five read `response.stop_reason`.